**When should Bundles be attached to a Slack channel in Claude Tag?**

*I'm new to this. My script enables Claude in approved Slack channels on Monday, and I was going to sort out tool access later in the week. Does the timing matter?*

It does. A Bundle is a named set of access, and you should attach each Bundle that a channel needs right after you turn Claude on there. That way, the channel's first session has its tools.

In a Claude Tag API script, make it one sequence per approved channel: set up the channel with `enabled` (`Enabled` in C# and Go) set to `true`, then immediately attach its Bundles. The Claude Tag API is a beta that only Claude Enterprise organizations can use.